The MCP Server Evaluation Guide in the mcp-builder skill (Anthropic's anthropics/skills repository) forbids reading the server's implementation code while building an evaluation. Step 3 of its process puts it this way: "At NO stage should you READ the code of the MCP server implementation itself". Step 4, in which the server's tools are used to inspect content with read-only operations, repeats that the implementation code will not be read.